`partial_json` is the string field inside an `input_json_delta`, the kind of `content_block_delta` that the Claude Messages API uses to stream the arguments of a `tool_use` block. Each value is only a fragment. An example `get_weather` call starts with an empty string and then breaks in the middle of the city name, so the pieces make complete JSON only after they are concatenated.

```sse
event: content_block_delta
data: {"type":"content_block_delta","index":1,"delta":{"type":"input_json_delta","partial_json":""}}

event: content_block_delta
data: {"type":"content_block_delta","index":1,"delta":{"type":"input_json_delta","partial_json":"{\"location\":"}}

event: content_block_delta
data: {"type":"content_block_delta","index":1,"delta":{"type":"input_json_delta","partial_json":" \"San"}}
```